An application using a message thread (beta) on the Claude Messages API can stream one turn and not the next, or raise the output limit for a single long answer, without starting a new thread. Such per-turn changes are allowed for request fields outside two groups: those sent only on the create request, and those fixed to one value across the thread. Apart from `fallbacks`, which follows separate rules, the remaining fields may vary, including `stream`, `max_tokens`, `service_tier`, `metadata` and `stop_sequences`.